A developer at a help-desk software company has written a nightly job for the Claude API. Whenever Anthropic publishes a fresh list of qualifying companies, the job loops over hundreds of customer records and rewrites each one with the latest list ID.

That loop can be deleted. On Claude Platform, a mark is the `efs_edc_20261119` entry in a user profile's `policy_attestations`, set under the `platform-efs-attestation-2026-11-05` beta, which says that an end customer is eligible for zero data retention (ZDR). When Anthropic releases a new version of the eligibility list or retires an old one, marks that were already made don't change, and they don't need to be sent again.

The job is still useful in a smaller form: it can watch for a changed version ID and download the new file for customers who have no mark yet.